**Planning time and tokens for a full test run**

A graduate student has a short break between lab sessions and a small API allowance. She wants to run the notebook from the Claude Cookbook guide "Retrieval augmented generation" (July 2, 2024) and wonders whether it will fit.

The evaluations are meant to mirror a production evaluation system, so they can take a while. In the recorded run, the full 100-question end-to-end evaluation of the Level 3 pipeline (summary indexing plus re-ranking with Claude) took 10:31, roughly 10.5 minutes or about 6.3 seconds per question. Claude 3 Haiku generated those answers and Claude 3.5 Sonnet graded them.

Running the evaluations in full can hit rate limits, depending on her usage tier. To conserve tokens, she can skip the full end-to-end evaluation, which grades the final answers. The guide measures retrieval and end-to-end performance independently.